Prompt engineering techniques need not be language-specific to help with multilingual work: general prompting methods carry over and improve the quality of Claude's multilingual output. They sit alongside three multilingual practices, namely stating the input and output languages explicitly, submitting text in its native script instead of transliteration, and considering cultural and regional context. The general guidance is found in the Prompt engineering overview on Claude Platform.